**Enabling a federation rule across an organization**

One setting makes a Claude API federation rule cover all of an organization's workspaces, both current ones and any added in the future. Turning it off fails with a 400 error when that would leave the rule enabled in no workspace; rules whose only binding is the legacy `workspace_id` keep minting tokens. The setting is the boolean `applies_to_all_workspaces`, sent in the body of Update Federation Rule (`POST /v1/organizations/federation_rules/{federation_rule_id}`).